# Memo to a new marketplace owner: where a finding appears and what it means

You now own our Git plugin marketplace in Claude Enterprise, so you will be reading reports from the Plugins API. That API serves Claude Enterprise organizations only, and it is not available to Claude Console organizations or to those with HIPAA readiness enabled. Its two validation endpoints, `validate_repository` and `validate_archive`, describe what a synchronization of marketplace content would do.

Each finding has a stable code, and Anthropic might add codes. When you meet one you have never seen, its location tells you how to treat it:

- In `manifest_error_code`, it means the content could not be validated.
- As the `error_code` of a `plugin_errors` entry, it means that plugin would be skipped.
- As the `error_code` of a warning, it means validation saw no reason to skip the plugin.

One warning deserves a closer look than its position suggests. `marketplace_sync_plugin_not_scannable` is validation's estimate that a plugin's files are too repetitive for the content scan. You can see it even in an organization that does not scan plugins. Its absence is weak evidence, because a scan can end `errored` with no such warning beforehand.

When content scanning is on, the cost of files that the scan cannot check depends on whether the marketplace already holds the plugin. For an existing plugin, the update is skipped if the synchronization finds the problem, and members stay on the served version, which is the version they are currently given. For a plugin the marketplace has not held before, the synchronization stores it, the scan ends `errored`, and members do not get the plugin. Look at that warning first when it is attached to a newly added plugin.